An insurance software vendor hopes to reproduce a puzzling Claude Code session exactly, by feeding its instructions, available tools, and Claude's reasoning into a test harness. The developer exports the transcript and finds the setup missing.

A Compliance API local session transcript, available to Claude Enterprise organizations, records the conversation but not its configuration. Four things are always left out: thinking blocks, the request's system prompt, tool definitions, and MCP server configuration. Where the system prompt would be, a marker message reads `[system prompt content not shown]`. That marker normally appears once per session, and a session with no available content has none at all.

What the harness can use is the user prompts, assistant text, tool calls, and the text portions of tool results. The prompt and tool setup for a replay have to come from somewhere other than this transcript.